**Is something rewriting your history?**

Record every request body from one conversation that compacts or changes tools, strip each body's new turns, and diff it against its predecessor. That is the approach when you merely suspect edits to earlier content, have seen no error, and aren't on Claude Code. Where a third-party library or proxy handles your Claude API traffic, the useful diff is its outgoing request against the one your code handed it. Both methods hunt for changes that make thinking blocks, on preserved thinking models like `claude-haiku-5-5`, fail the prefix check.